**Incident review: three surprises in a PHP web app that calls `new Client()` with no arguments**

*Background.* The app builds `Anthropic\Client` without passing a credential. It was upgraded to the Anthropic PHP SDK release for API version `2026-10-21`. In that release, such a client takes the first of these that is set:

1. `ANTHROPIC_API_KEY`
2. `ANTHROPIC_AUTH_TOKEN`
3. the profile that `ANTHROPIC_PROFILE` names
4. the workload identity federation variables
5. the active profile on disk, meaning the one named in the `active_config` file, or `default` otherwise

*Production: one log line per page view.* The error log filled with this message:

```text
Anthropic: ANTHROPIC_API_KEY and ANTHROPIC_AUTH_TOKEN are both set. Using ANTHROPIC_API_KEY.
```

Both variables were defined, so the client sent the key and left its `authToken` property empty. The SDK writes the warning through `error_log()` once per process, and on a web server that amounts to once per request. Unsetting the unused token variable ended it.

*Staging: an exception at construction.* Neither the key nor the token variable was set there, and `ANTHROPIC_PROFILE` still pointed to a deleted profile. Earlier SDK versions passed over a missing or invalid profile. This release throws `Anthropic\Core\Exceptions\AnthropicException` from `new Client()`. Correcting the profile name resolved it.

*A worker host: a different identity.* That machine had federation variables and also an active profile on disk. The old order put the active profile first, and the new order puts federation first, so the worker began authenticating through federation. The team also checked hosts that lack an `active_config` file. Those used no profile before and now fall back to `default` when nothing earlier in the list is set.